An agent that drops a tool on one turn and adds it back on the next alters its `tools` array each time, and prompt caching on the Claude API needs a byte-identical prefix. Shuffled tool order or `input_schema` JSON that serializes differently from call to call does the same damage. The stable pattern is one unchanging list, one fixed order and deterministic schema serialization such as key sorting. When the array does differ, cache diagnostics reports the miss reason `tools_changed`.